Management fees, incentive fees, and carry can be recomputed for each investor directly from the fund documents, provided the terms from side letters and the limited partnership agreement (LPA) sit in a structured table. Code performs the calculation, and wherever the results differ from the administrator's numbers, Claude explains the gap. Anthropic's guide "The AI investment firm" presents this under the title "Recalculating fees, carry, and waterfalls".